**Credentials and plugin marketplaces in a temporary outage profile**

To get a sales team working while their bootstrap server is offline, Ingrid starts a shared Claude Desktop profile from the settings that her own account normally receives. The bootstrap server is the HTTPS endpoint that returns each user's configuration, and hers includes personal values.

The temporary profile, used with `bootstrapEnabled` set to `false`, needs two adjustments. Because the server sends each user their own inference credential, Ingrid creates a temporary credential for the profile and revokes it after the devices return to the server. She leaves out other credentials and identifiers that belong to one user, such as a personal token for an MCP server.

She also copies every `allowedPluginMarketplaces` entry, because the app uninstalls the plugins of any marketplace that the profile leaves out. Retention periods stay out of the profile, since they can delete sessions irrecoverably.